**Q: Quickest way to check that my Notion token works?**

Call `GET /users/me`. It returns the bot user that belongs to your integration, and the notion-api skill in the notion plugin of anthropics/claude-tag-plugins calls it "Good for auth sanity checks."

The Notion API has two other user endpoints. `GET /users` lists all users in the workspace, which includes both people and bots, and it pages with the parameters `start_cursor` and `page_size`. `GET /users/{id}` returns a single user by ID. All three paths sit under `https://api.notion.com/v1/`.